gofmt, the standard Go code formatter, is what the Anthropic SDK for Go uses to format its code. Contributors working in the anthropics/anthropic-sdk-go repository on GitHub run it through a script that the repository's CONTRIBUTING.md lists under its formatting heading:

```sh
$ ./scripts/format
```